**The "See what Claude learned about you" button**

"See what Claude learned about you" is a button offered after a memory import from another AI provider into Claude. Clicking it starts a new conversation with this prompt: "I updated my memory. What did you learn about me?" On the legacy memory experience, Claude's older memory version, the updated memory appears within 24 hours of the import. Memory imports are experimental and may not always be incorporated successfully.